Anthropic-managed encryption, rather than your customer-managed encryption key (CMEK), can apply to specific records that Anthropic may preserve in three narrow cases. The first is a legal requirement to retain records, for example material reported to NCMEC under 18 U.S.C. § 2258A. The second is exigent risk of serious harm, for example CBRNE weapons development, offensive cyberattacks, or imminent threats of violence. The third is a violation of Section D.4 of Anthropic's Commercial Terms of Service, or of equivalent terms in the customer's other applicable agreement with Anthropic.